Serving infrastructure is the set of components around a Claude model, including the request router, safety classifiers and sampling logic. Unlike the model weights, which are fixed for a given model ID, this infrastructure can change over time. Updates to it occasionally produce minor differences in observable behavior, even though the ID and weights are the same. For unexpected differences on a previously stable ID, an infrastructure update is the most likely cause.